**`slack_workspaces.retrieve` in the Anthropic Python SDK**

`slack_workspaces.retrieve` is the Python form of Get Slack Workspace in the Claude Tag API, a beta for Claude Enterprise organizations only. Its argument is the API's `slws_` ID, which you get by filtering List Slack Workspaces with `slack_workspace_id`. The returned workspace object exposes its Claude Tag settings under `settings`, `instructions` among them.

```python
import anthropic

client = anthropic.Anthropic()

workspace = client.beta.organization.claude_tag.slack_workspaces.retrieve(
    "slws_011CZkZnWa7xPc3uJfZe5LgT"
)

print(workspace.settings.instructions)
```